A junior analyst at a healthcare fund has a trial's identifier and a pile of documents. She needs to know where each file goes and how to fetch the registry entry from the command line.

The Clinical Trial Forecast skill, from Anthropic's anthropics/life-sciences repository, works in a run folder with three subfolders. `uploads/records/` holds ClinicalTrials.gov records, `uploads/docs/` holds documents, and `outputs/` receives results. One command creates them:

```
mkdir -p ~/trial-forecast/uploads/records ~/trial-forecast/uploads/docs ~/trial-forecast/outputs
```

The skill takes records as API v2 JSON, and curl can download a single one. She replaces `NCT01234567` with the NCT id, the ClinicalTrials.gov identifier, of the trial she wants:

```
curl -o ~/trial-forecast/uploads/records/NCT01234567.json "https://clinicaltrials.gov/api/v2/studies/NCT01234567?format=json"
```

Her papers and protocols are copied into `uploads/docs/`.